`CustomID`, in the Anthropic Go SDK, is the key that ties a Claude Message Batches API result to the request that produced it. The developer sets it on each request, and it comes back on each result. Results arrive in any order, so position must never be used for matching.

```go
answers := map[string]string{}
stream := client.Messages.Batches.ResultsStreaming(ctx, batch.ID, anthropic.MessageBatchResultsParams{})
defer stream.Close()
for stream.Next() {
    result := stream.Current()
    if r, ok := result.Result.AsAny().(anthropic.MessageBatchSucceededResult); ok {
        for _, block := range r.Message.Content {
            if text, ok := block.AsAny().(anthropic.TextBlock); ok {
                answers[result.CustomID] += text.Text
            }
        }
    }
}
if err := stream.Err(); err != nil {
    log.Fatal(err)
}
```